**What `$.ui.place` resolves with**

`$.ui.place`, the Claude Code mod call that adds a row to the terminal transcript (v2.1.314 or later), reports whether the row was shown. When the terminal draws it, the result is `{ isPlaced: true, requestId }`. In any other case `isPlaced` is `false`, and `reason` explains the cause, for example `no attached surface draws placed rows yet`. Reaching the limit on how many rows a mod can have at one time is another possible cause.